**Secrets exported in a shell profile**

For convenience, a DevOps engineer named Luis exports his cloud credentials and several API tokens in his shell profile, so every tool finds them. He then adds a small note-taking Model Context Protocol (MCP) server and wonders what it can see.

Potentially, it can see all of them. A locally launched MCP server may inherit the environment of whatever launched it, so globally exported credentials are potentially readable by every server Luis runs, including ones that have no use for them.

The fix is to pass secrets per server. Luis removes the exports from his shell profile and uses the per-server environment configuration in his MCP client's config file, so each server sees only its own credentials. That file sits at a predictable location on disk, so for long-lived secrets he should prefer the operating system's secret store where his client supports referencing it.